**Q:** Python, Anthropic SDK, Amazon Bedrock. Is there a client flag for dynamic global routing to Claude Opus 4.6?

**A:** The switch is in the model ID. Put `global.` in front of the base model ID to use a global endpoint, which routes dynamically for maximum availability:

```python
from anthropic import AnthropicBedrock

client = AnthropicBedrock(aws_region="us-west-2")

message = client.messages.create(
    model="global.anthropic.claude-opus-4-6-v1",
    max_tokens=256,
    messages=[{"role": "user", "content": "Name three uses for a paperclip."}],
)
```

Watch the SDK version. The latest SDK sends API version `2026-10-21` by default, and models numbered 4.6 or lower on `bedrock-runtime` don't support it, so such requests can return a 400 error. Install with `pip install -U "anthropic[bedrock]<2"` and pin the version so that a later install doesn't upgrade it.